**Q: PowerShell command refused in Claude Code over an "invisible character." Which characters, and what if the command needs one?**

Claude Code's PowerShell tool won't run a command containing U+FEFF (byte order mark) or U+180E (Mongolian vowel separator). The error starts with `Error: command contains the invisible character U+FEFF (byte order mark) or U+180E (Mongolian vowel separator), and was not run.`

The message then offers three ways out. The character can simply be removed. The text that needs it can be kept in a file that the command reads. Or the character can be written as an expression inside a double-quoted string, in one of these forms:

```powershell
"$([char]0xFEFF)"
"$([char]0x180E)"
```

The second and third options cover a command that really does need the character.